**Any advice from an enterprise that has already deployed Claude Code's auto mode widely?**

Garner Health is one such company: it rolled out Claude Code in February to all 550 employees across every function. In Anthropic's August 7, 2026 article "Running auto mode in production," Garner's platform engineering manager, Evan Magnussen, advised other enterprises to lean in and build the right controls, so that they can empower engineers while ensuring safe deployment. Auto mode is the Claude Code setting in which a classifier, instead of a person clicking through prompts, evaluates each action and blocks potentially harmful ones. The controls Magnussen pointed to at Garner were telemetry and relatively standard workflows.